**Q: Smallest working config for a Bedrock memory store in the Anthropic Terraform provider?**

Declare an `anthropic_beta_bedrock_memory_store` resource, give it a Terraform label of your choice, and set `name`. A memory store is a named container for agent memories on Amazon Bedrock. A short configuration looks like this:

```terraform
resource "anthropic_beta_bedrock_memory_store" "example_beta_bedrock_memory_store" {
  name        = "User Preferences"
  description = "Per-user preferences and project context."
}
```

Of the two arguments shown, only `name` is required. The `description` line is optional and can be dropped if you want the bare minimum. The provider (`anthropics/anthropic`) is in public beta, so later releases may require changes to the configuration.